`toolSearchEnabled` stopped being necessary for turning on tool search in some third-party (3P) deployments with Claude Desktop v1.49585.0 (2026-09-08). That release stopped suppressing Claude Code's experimental features on Claude API, Google Vertex AI, Amazon Bedrock, and Bedrock Mantle deployments that set no custom base URL, so tool search became on by default there. On Vertex AI, this applied with Claude 4.5 and newer models. Gateway and Foundry deployments, and those four providers behind a custom base URL, were unchanged.